Anthropic's Enterprise AI Transformation Guide for Retail recommends three strategic pilot projects that it says deliver rapid value for retail organizations. The first is demand forecasting and inventory optimization. The second is AI-powered customer service and support. The third is AI-powered content generation and marketing optimization. For each one, the guide describes what the system does, explains why the pilot builds operational confidence, and states the value a retailer can expect.